In mid-August 2025, the technical lead at a small analytics startup read that Claude could now accept far longer prompts. She asked a colleague whether their account could use the feature yet.

The answer depended on the account's rate limits. When Anthropic announced long context support for Claude Sonnet 4 on August 12, 2025, meaning a context window of up to 1 million tokens, the feature was in public beta on the Claude Developer Platform. Access there was for customers with Tier 4 and custom rate limits. Anthropic said broader availability would roll out over the following weeks. A team outside those groups at announcement time was therefore not yet in the initial beta on that platform and had to wait for the wider rollout.